`authorization_servers`, in the MCP server's `/.well-known/oauth-protected-resource` document, holds the new `issuer` exactly, including any path. This applies to split metadata, the Claude Enterprise method that edits OAuth documents so that Claude signs in through an MCP tunnel. With a route named `docs` for the MCP server and one named `auth` for the authorization server, an excerpt looks like this:

```json
{
  "resource": "https://docs.abc123.tunnel.anthropic.com/mcp",
  "authorization_servers": ["https://auth.abc123.tunnel.anthropic.com"]
}
```